No message arrives from Anthropic when a customer stops letting a developer's app bill their Claude organization, which leaves the developer responsible for checking that customers remain linked. The developer's side can also cut the tie, either from the back end through the API or in the Claude Console, where an Admin of the developer's organization unlinks the customer. Those are the usual endings, though not the only ones, for a connection in the Linked billing beta.